Two of the three tool result work items in the Model Context Protocol (MCP) Core Primitives Working Group have a named champion. For stability it is David Soria Parra (Anthropic, GitHub @dsp-ant), and for shape it is Kurtis Van Gent (Google, GitHub @kurtisvg). These same two people hold the Lead role in the group.